iCloud sync is what keeps a phone in step when Claude for Desktop on a Mac works with Messages and Apple Notes. Claude reads the threads and writes the notes on the computer, through the desktop app's extensions. As long as Messages and Notes both sync over iCloud, the phone stays current with that work, and nothing has to be set up on the phone.